A site reliability engineer inherits a host from a colleague and wants to know whether the rules file in the repository is really the last word on what each agent sandbox may do.

It is not guaranteed to be. The host runs the NVIDIA OpenShell demo for Claude Managed Agents from anthropics/claude-quickstarts, where the gateway is the local service that creates sandboxes and keeps their policies and logs. The gateway can overrule `policy.yaml` in two ways. A global policy replaces every sandbox's policy. Automatic approval adds rules that OpenShell drafts from blocked connections.

Both features are off by default, so neither applies unless someone has turned it on. Before relying on `policy.yaml` alone, she should find out whether her colleague enabled either one on that gateway.